**We already have Legacy ZDR. Can we run Covered Models without giving it up?**

Yes, for supported Covered Models, if your organization gets the data retention exemption. Covered Models are the Claude models that require data retention. On Claude Platform, the Enterprise Frontier Safeguards (EFS, in beta) application in Anthropic's Verification Portal also covers this exemption. With it, an organization that already has Legacy zero data retention (Legacy ZDR) can use supported Covered Models under that arrangement.

The word "already" matters. The exemption builds on Legacy ZDR that is in place, and it does not switch Legacy ZDR on for an organization that lacks it. It is also limited to internal-use organizations that don't have HIPAA readiness turned on.